To show who matters at an account, Claude looks at just 5 people: the company's top contacts when ordered by member score from highest to lowest. Every one of them receives a label, chosen from Champion, Economic Buyer, Influencer, End User and Unknown. These instructions make up the stakeholder mapping step of the account-planning command `generate-account-plan`, which belongs to the Common Room plugin in Anthropic's knowledge-work-plugins repository on GitHub.